Confluence comments come in two types, as the API reference in the confluence-api skill (part of Anthropic's claude-tag-plugins repository) describes them. A footer comment belongs to the page-level thread at the bottom of the content. An inline comment is anchored to highlighted text and is created from the editor. The reference notes a limit on the second type: the Confluence Cloud REST API can read inline comments and reply to them, but it can't anchor a new selection.